A managed service provider's technician wants to see how a client's reception area is configured in Zoom Phone and then change one option at a time. The Zoom Phone API splits this work on common areas across two paths: one that reads the settings, and one that acts on an individual setting chosen by `settingType`.

```
GET    /phone/common_areas/{commonAreaId}/settings                getCommonAreaSettings
POST   /phone/common_areas/{commonAreaId}/settings/{settingType}  AddCommonAreaSetting
PATCH  /phone/common_areas/{commonAreaId}/settings/{settingType}  UpdateCommonAreaSetting
DELETE /phone/common_areas/{commonAreaId}/settings/{settingType}  deleteCommonAreaSetting
```

GET returns the common area's settings. POST adds a setting, PATCH updates it and DELETE removes it. The operation IDs vary in capitalization: the add and update IDs begin with a capital letter, while the get and delete IDs do not. This listing comes from the Phone reference, `skills/rest-api/references/phone.md`, in the partner-built Zoom plugin of Anthropic's knowledge-work-plugins repository.